Claude Desktop on third-party (3P) keeps user data on the device and doesn't encrypt much of it. Conversations and settings are stored unencrypted, and so is the locally applied configuration, apart from its API keys. On Windows and Linux, two more kinds of data are unencrypted: the user's sign-ins to plugin servers, and secret plugin settings entered in **Code**. Whether these files are protected at rest depends on the device's full-disk encryption, such as FileVault or BitLocker.